**Admin settings for Enterprise Managed Auth**

The admin settings in a product that supports Enterprise Managed Auth for Claude connectors (Team and Enterprise plans) belong to each workspace's administrators and nobody else. A workspace is the customer's tenant. The settings are:

- **On or off**: turns the feature on or off for the workspace.
- **Trusted issuer URLs**: a field to set and remove them, which requires `https` and allows Claude issuer URLs.
- **Tenant ID**: the product's ID for the workspace, to copy, if the product uses one.

Each Claude organization has its own issuer, so permitting several URLs helps customers with multiple organizations.